Users of Claude Desktop sign in again to any connector that shows a **Connect** prompt after their fleet moves to the Enterprise Admin Console, since that sign-in isn't migrated. Where users authenticate through the organization's identity provider (OIDC), the repeat prompt comes from all of the connectors they had previously signed in to. For a server able to take a token in a header, the option to use instead is a **Headers helper script**.